# Reference card: reading a Claude message thread response before the next turn

Message threads (beta header `message-threads-2026-08-12`) let a Messages API client send only new messages in a *continue* request after an initial *create* request. Whether a response's `id` is usable depends on the signals below. When the thread uses server-side fallback on the Claude API, check `stop_reason` before `usage.iterations`.

| Signal | Meaning | Next step |
|---|---|---|
| `stop_reason: "refusal"` | The refused turn might be stored | New create request that omits or rephrases the turn |
| Refusal with a `compaction` block | The summary was refused and nothing was stored | The refusal recovery above does not apply |
| `schema_enforcement_failed` (rare; models later than Claude 5.5) | Output didn't match the schema | Skip its tool calls, don't continue |
| `error` event after part of a strict tool call has streamed (same models) | Output didn't match the schema | Same |
| Dropped stream with a strict tool or a JSON output format | Handle like a mismatch | Same |
| `fallback_message` entry in `usage.iterations` | A fallback model wrote the reply | New create request |
| None of these | Normal turn | Continue from the `id` |

**Schema rows.** The ban on continuing holds even when the API did store the response.

**Streams.** The `fallback_message` entry is read from the final `message_delta` event.

**Fallback row.** Because a thread stays with one model, a reply written by another model is delivered to you but not saved, which leaves its `id` unusable for continuing. The new create request carries the full conversation, that reply, and your next message, with the `server-side-fallback-2026-07-01` beta header still attached. Run its response through this table again, and continue the new thread once no `fallback_message` entry appears.